An engineer at an online shop wants a summary of what needs attention each morning, produced before anyone has signed in to the back office. Nobody will be at the keyboard to type a question, so the agent has to be started by a program.

Anthropic's commerce-agents GitHub repository includes a script for this: `merchant-agent/managed-agents/scheduled-digest/run_morning_digest.py`. It runs the merchant digest without an operator. The script takes exactly one `MerchantAgent` turn, using `merchant_agent_runtime`, the repository's Messages API runtime, and in that turn it asks what needs attention today.

As shipped, the turn runs over the retail example's mock merchant, so the engineer's first run describes sample data rather than the real shop. Although the script sits under the `managed-agents` directory, the run is headless and uses the Messages API runtime.